An obligation to notify the other party of a potential breach is unusual in an NDA but not harmful, and it sends the agreement to counsel. Other small departures have that effect too: a return/destruction clause missing an explicit retention exception (probably implied, but worth adding), workable marking requirements, a slight imbalance in a mutual NDA such as broader permitted disclosures for one side, or acceptable but non-preferred governing law. Where the NDA is not fundamentally problematic, triage-nda, a skill in Anthropic's legal plugin (knowledge-work-plugins repository), classes any of these as YELLOW.